**Exercise with answer key: reading a Claude API user profile request**

A language-tutoring app built on Claude registers each learner as an end customer by creating a user profile, the Claude Platform record that lets Anthropic attribute requests to that learner. The app sends this body to `POST /v1/user_profiles`:

```json
{
  "external_user_details": {
    "entity_type": "individual",
    "country": "ES",
    "onboarded_at": "2026-03-15T10:00:00Z"
  },
  "metadata": {
    "plan": "pro"
  }
}
```

**Questions**

1. What type of profile results?
2. Is `metadata` in the right place?
3. Which other fields could go inside `external_user_details`?
4. Which of the fields shown could be removed?
5. Will Anthropic confirm that the learner's country is correct?
6. Do the learner's practice conversations end up in the profile?

**Answers**

1. An `application` user profile. The body has no `access_type`, and that omission yields the type intended for end customers who use your product.
2. Yes. `metadata` is a separate top-level object next to `external_user_details`, not nested inside it.
3. Examples are `reference_id` (such as `"user-4821"`), `account_status` (such as `"active"`), and `email_hash`.
4. All of them. Every field is optional and no identifying information is needed; a body of just `{}` also returns a profile with its `uprof_` ID.
5. No. Anthropic doesn't verify the details that a platform sends.
6. No. A profile has no conversation content. It consists of the details the app sends about the learner, together with any program status or enforcement status that Anthropic sets.